**`headersHelper` and shared search keys**

`headersHelper` is the executable that supplies the vendor key for built-in web search in Claude Desktop on third-party (3P). If it returns one shared hosted-vendor key, every device has that same key, and a local user can extract it. Take the key from a vendor account or team kept for Claude Desktop alone, so that exposure is limited to billing abuse on that key. For regulated environments, set spend caps and rotate the key on a schedule, or have `headersHelper` fetch a per-user key. Tavily and Exa support per-user or per-team keys.